The lowercase screenbrowser component is one of two parts of the Screen Browser plugin in the Claude marketplace. Its description says it records a video of a web app with Screen Browser and lists the kinds: "a demo, tutorial, walkthrough, promo, onboarding or launch video, or a video for a pitch deck." The description also says when it applies, namely when someone asks to make a video of their app.